An engineer on a video-captioning pipeline has the identity token that the Claude API rejected, but it looks like an unreadable string separated by dots. He wants to see what it says and doesn't know what to examine first.

With Workload Identity Federation, that token is the JWT assertion sent in the token exchange. If the authentication history in the Claude Console hasn't settled the question, decode the payload:

```bash
jq -rR 'split(".")[1] | gsub("-";"+") | gsub("_";"/") | @base64d | fromjson' <<< "$JWT"
```

Then compare it with the issuer and federation rule configuration in this order:

1. Check `iss` against the registered `issuer_url`.
2. Check `aud` against the rule's `audience`.
3. Check `sub` against `subject_prefix`, plus each entry in the rule's `claims` map.
4. Check the time claims `exp`, `nbf` and `iat`.
5. Check that the JWKS, the issuer's public key set, is reachable.